**`retrieve`, `update` and `archive` on federation rules (Anthropic TypeScript SDK)**

`client.organization.federation.rules.retrieve(federationRuleID)` reads one federation rule in the Anthropic TypeScript SDK by calling GET /v1/organizations/federation_rules/{federation_rule_id}. The sibling method `update(federationRuleID, { ...params })` changes the rule with a POST to that same path. A third method, `archive(federationRuleID)`, archives it with POST /v1/organizations/federation_rules/{federation_rule_id}/archive. Each of the three returns a `FederationRule`. The federation rule methods do not include `delete`.

```
client.organization.federation.rules.retrieve(federationRuleID) -> FederationRule
client.organization.federation.rules.update(federationRuleID, { ...params }) -> FederationRule
client.organization.federation.rules.archive(federationRuleID) -> FederationRule
```